A developer at a furniture retailer wants Claude to write product descriptions, and the company already runs everything in a Google Cloud project. She assumed there was one way to reach Claude from there, but the console and her colleagues point to two different things.

Both are real. A Google Cloud project can use Claude through either of two offerings, and the difference is who operates the service:

* **Claude Models on Google Cloud (Anthropic managed):** Anthropic operates the Claude API.
* **Claude Models on Google Cloud (Google managed):** Google operates Claude models as part of Google Cloud's Agent Platform.

If she wants the Claude API itself, run by Anthropic, the Anthropic managed offering fits. If she wants Claude as a model that Google runs within Agent Platform, she picks the Google managed one. Either way she uses Google Cloud credentials, and charges appear on her Google Cloud bill.